`fetch_entra_token` is a Python function that gets the Microsoft Entra token an Azure managed identity exchanges for Claude API access. It uses `IDENTITY_ENDPOINT` on App Service, Functions and Container Apps, and otherwise the Instance Metadata Service on VMs and VM Scale Sets. `<APP_ID>` is the audience app registration's client ID. Add `client_id=<IDENTITY_CLIENT_ID>` to the params to select among several user-assigned identities.

```python
import os
import requests

AUDIENCE = "api://<APP_ID>"

def fetch_entra_token() -> str:
    if endpoint := os.environ.get("IDENTITY_ENDPOINT"):
        response = requests.get(
            endpoint,
            headers={"X-IDENTITY-HEADER": os.environ["IDENTITY_HEADER"]},
            params={"api-version": "2019-08-01", "resource": AUDIENCE},
            timeout=5,
        )
    else:
        response = requests.get(
            "http://169.254.169.254/metadata/identity/oauth2/token",
            headers={"Metadata": "true"},
            params={"api-version": "2018-02-01", "resource": AUDIENCE},
            timeout=5,
        )
    response.raise_for_status()
    return response.json()["access_token"]
```